Should an application tidy up a turn that two models wrote, by merging text or dropping the refused part before the next request? It shouldn't. Cleanup belongs in the display only. What is sent to the Claude API stays as it arrived, with no complete block edited or omitted. This requirement covers any turn that contains a `fallback` block, which Resumable Messages (a beta feature) returns when a refused turn passes to another model through a retry or server-side fallback.